**Q: I know my WSL2 subnet. What exactly do I type on the Windows side so that Claude Code in WSL2 can reach IntelliJ IDEA?**

Open PowerShell as Administrator and create an inbound TCP rule in Windows Firewall:

```powershell
New-NetFirewallRule -DisplayName "Allow WSL2 Internal Traffic" -Direction Inbound -Protocol TCP -Action Allow -RemoteAddress 172.21.0.0/16 -LocalAddress 172.21.0.0/16
```

The range `172.21.0.0/16` is an example. Replace it in both `-RemoteAddress` and `-LocalAddress` with your own WSL2 subnet, which is the first two segments of the address from `hostname -I` followed by `.0.0/16`. Once the rule exists, close and reopen both the JetBrains IDE and Claude Code so that it takes effect.